**A queued pull request whose approval check then fails**

Finding a pull request in a GitHub merge queue isn't proof that its approval check passed. Admission follows GitHub's rule, which normally waits for required checks to pass, yet a pull request can get in while a check is in progress. This applies to the **Claude Approvals** check, which doesn't evaluate the commits the queue creates. Take the pull request out of the queue when its Claude Approvals result arrives after entry and isn't a pass.